**Analytics additions in Anthropic Ruby SDK 2.22.0 and 2.23.0**

Organization plugin analytics gained plugin IDs in Anthropic Ruby SDK 2.22.0, released on 2026-12-16. User analytics gained connector file upload and download counts in version 2.23.0, released on 2026-12-18. Version 2.23.0 also extended the analytics users report, which began including each user's tagged request count.